A prompt can contain characters that nobody sees on screen, namely invisible Unicode formatting and tag characters. Since release 2.1.277, Claude Code strips them out. The resulting text is not sent straight away: the cleaned version is first displayed for review. The Claude Code changelog lists this under 2.1.277 as an improvement to prompt handling.